`metadata.user_id` places a requirement on any proxy or gateway of your own that handles model calls from a self-hosted Claude Managed Agents server. On the calls that carry this field, the proxy or gateway must accept it in the request body, and a rejection makes every model call fail. The field can also travel onward when a model gateway or proxy passes a call to another provider.